The optional `version` field of an Agent Skill entry in the Claude Messages API `container` parameter takes a format that depends on the Skill's source. Anthropic Skills, the pre-built ones, have date-based versions such as `20251013`. Custom Skills, which you upload, have version IDs such as `skver_01AbCdEfGhIjKlMnOpQrStUv`. The value `latest` is accepted for both sources.